Working from a train with patchy coverage, a consultant named Ingrid uses a Claude Code plugin that connects to a hosted tool service. She wonders what happens between her machine and that service, and whether a dropped link means reconnecting by hand.

Her plugin uses an SSE (Server-Sent Events) Model Context Protocol (MCP) server, and the plugin-dev mcp-integration reference, `server-types.md`, describes its connection lifecycle in five stages. Initialization establishes an HTTP connection to the configured URL. The handshake negotiates the MCP protocol. During streaming, the server sends events via SSE. For requests, the client sends an HTTP POST for each tool call. The fifth stage is reconnection, which happens automatically on disconnect. According to that lifecycle, a drop on Ingrid's train leads to an automatic reconnection attempt.